`workflow_run_id` and `parent_thread_id` are two fields on the threads listed for a Claude Managed Agents (beta) session. The first is `null` except on the threads of a workflow run. The second is `null` for the primary thread, which the full list includes, and every other thread in the list is a child thread. In Python, `null` appears as `None`.